Turning an organization's IP allowlist on or off is a settings task in the Claude Console or claude.ai, done by a person who manages the allowlist, for example an owner or admin. No API call performs it. What automation can change is the set of ranges shown on that same settings page, and it does so through the beta IP allowlist endpoints of the Claude Admin API.